General Legal, a law firm, says that its connector for Claude lets users kick off new legal projects from the conversations and workflows they are already in. According to the firm, the counsel is the same as General Legal otherwise provides. It names four activities that run through Claude: opening matters, asking questions, responding to the attorney's comments, and downloading the redlined document.